**`Hub.drain` in the Claude Cookbook latency multi-agent recipe**

`Hub.drain(name)` collects an agent's pending messages in the Python Claude Cookbook recipe "Multi-agent teams under latency pressure and budgets". `Hub` is the run's shared state. The method empties the named agent's inbox, replaces its event with a new one, and returns the messages as formatted text, or an empty string if there were none.

```python
def drain(self, name: str) -> str:
    msgs, self.inbox[name] = self.inbox[name], []
    self.event[name] = asyncio.Event()
    if not msgs:
        return ""
    body = "\n".join(
        f'<agent-message from="{m["from"]}">\n{m["content"]}\n</agent-message>' for m in msgs
    )
    return f"\n\n[Messages received while you were working:]\n{body}"
```